Halfway through a long debugging thread in Slack, Ingrid asks her admin to give Claude Tag better instructions for the monitoring tool. The admin adds the plugin to the channel and tells her it's done. Ingrid asks her question again in the same thread, and Claude works exactly as before.

The plugin, a packaged set of reusable skills, was added correctly. In Claude Tag, adding or removing plugins and skills applies to new threads only. A thread that is already running keeps the set it began with.

Ingrid starts a fresh thread in the channel, and the session there picks up the plugin automatically. Removal works the same way. If the admin later takes the plugin out, threads that began with it still have it, and new threads start without it.